An outside contributor, Bea, opened a pull request from her fork of a company's SDK repository and commented `@claude review`. Nothing happened, so she asked the maintainer, Tom, why.

Code Review, the managed service in which Claude reviews GitHub pull requests, skips fork pull requests in automatic reviews and accepts a comment command there only from someone with write access to the base repository. Bea doesn't have it and Tom does, so Tom posts the command.

The usual conditions for comment commands apply to him as well:

* It is a new top-level pull request comment, not an inline comment, a review body or an edit.
* The whole command sits on one line at the start of the comment.
* The pull request is open.

Comments from bots don't start reviews, so a bot can't post the command in his place.